Every morning, an iOS developer named Grace opens the terminal on her Mac, launches Claude Code and picks Sonnet 5.5 by hand. She would like it to be ready without that extra step.

Setting the `ANTHROPIC_MODEL` environment variable makes a model the default for all future Claude Code terminal sessions. Her `echo $SHELL` output is `/bin/zsh`, so she uses zsh, the macOS default, and its config file is `~/.zshrc`. She appends the export with the model ID for Sonnet 5.5, then applies the change:

```bash
echo 'export ANTHROPIC_MODEL="claude-sonnet-5-5"' >> ~/.zshrc
source ~/.zshrc
```

To finish, Grace closes the terminal completely, reopens it and runs `claude`. Any other supported model ID, such as `claude-opus-5-5` for Opus 5.5, can replace `claude-sonnet-5-5` in the same command.